There is a race in custom waiting rooms on the Zoom Video SDK: Admit can be clicked while the customer is still joining the waiting session, and the command channel will not replay the transfer message afterward. As protection against that race, the web troubleshooting guide of the partner-built Zoom plugin in anthropics/knowledge-work-plugins words its suggestion as "Consider one-time transfer lookup on customer waiting join as race guard."